**Background runs stopped after switching modes**

This morning Aiko, a mobile developer, started Claude Code in auto mode, and long builds ran while she chatted. Later she switched permission modes to review some edits. Now Claude waits silently for each build script.

Aiko's session uses Code Mode, the experimental feature in which Claude writes JavaScript that makes tool calls. Background code, which lets her keep talking and can run for up to two hours, is tied to auto and `bypassPermissions` modes. Because her session first started in one of those two modes, the first thing to try is pressing `Shift+Tab` until she is back in the mode it started in.

If Claude still waits after that, she exits and runs this command with Code Mode on:

```bash
claude --continue --permission-mode auto
```

A session that first started in any other mode needs a new session instead.